Precedent Transactions is a conditional part of the equity research report template in Anthropic's initiating-coverage skill (anthropics/financial-services repository), marked "[If Applicable]". When it is included, it presents a table of past deals with columns for date, target, acquirer, deal value in $B, EV/Revenue, EV/EBITDA and premium, where EV means enterprise value. A Median row closes the table and covers the two multiples and the premium. A "Control Premium Analysis" follows, discussing the premiums that are typical in the industry.